# Design note: a service that syncs Plugin installation settings through the Claude Plugins API

The service keeps a list of desired installation settings for organization-owned Plugins and writes them with the Set Plugin Installation Setting endpoint, `POST /v1/organizations/plugins/{plugin_id}/installation_settings/{target}`. It assumes a Claude Enterprise organization without HIPAA readiness enabled, since the Plugins API is unavailable with HIPAA readiness and unavailable to Claude Platform (Claude Console) organizations.

**Credential.** The service authenticates with an Admin API key carrying the `write:plugins` scope, which is the credential this endpoint accepts.

**Headers.** Every request sends `anthropic-version`. The header `anthropic-beta: ce-plugins-2026-09-01` is optional, and the service omits it; a request lacking the beta header is obliged to include `anthropic-version`.

**Storage key.** The returned `PluginInstallationSetting` object has no identifier of its own, because the Plugin's ID and the target together address it. Local records therefore use (`plugin_id`, `target`) as their key and store `installation_preference`, `created_at` and `updated_at` from the response.

**Throughput.** An organization gets 60 requests per minute, counted across all Plugins API requests that create, change, or delete something. The limit is per organization, so the service runs below 60 to leave room for other tools that modify Plugins. Its queue also keeps only one write per Plugin in flight.

**Error handling.** The client parses `error.details.error_code` from error bodies. One code is specific to this endpoint: `sandbox_egress_restricted`, returned with HTTP 403. The service records it separately from the general HTTP errors that any Claude API method can return.